**Truncated tool input and no closing event**

Suppose a Claude API stream delivers part of a tool's input, the input breaks off, and no further block follows. With strict tool use (`strict: true`, schema enforcement on tool inputs), this is how an unfinished call looks: receiving the start of a call doesn't mean that the call will complete. The block is left open, and the event that it never receives is `content_block_stop`.